The `evaluation/` directory of the Claude Cookbook knowledge graph guide holds an evaluation harness that gives the pipeline a feedback loop. Change the extraction prompt, rerun the scorer, and watch how F1, the score combining precision and recall, moves. The guide presents this loop as what turns a demo into a production system. The standalone Python scorer runs from the repo root:

```
uv run python capabilities/knowledge_graph/evaluation/eval_extraction.py
```